**Strict startup in self-hosted Claude Managed Agents, and what it asks of an operator**

A self-hosted Claude Managed Agents server treats several configuration mistakes as reasons not to run. Three conditions stop it at startup. The first is a key in the YAML settings file that the server doesn't know, such as a misspelled `levle` under `logging`; the error gives the key's location. The second is a setting labeled "Environment only" that someone placed in the file. The third is a setting restricted to one provider, store or secret manager, a `bedrock` only setting for example, that is set while a different one is active.

A rejection doesn't always point to a mistake in the file. If the refused setting is one that the self-hosted documentation shows, upgrade the server.

Since an edit can keep the server from starting, every change to the file should end with a check that it did start. The misleading signal differs by platform.

On Docker Compose, `docker compose restart cma-server`, run from the directory holding `compose.config.yaml`, completes successfully whether or not the server came up. Follow it with `docker compose ps cma-server` and look for `healthy`.

On Kubernetes, the old servers can hide the problem. If their replacements can't start, they continue on the earlier settings, but only until they restart themselves. Check the outcome with `kubectl -n cma-server rollout status deployment -l anthropic.com/role=server --timeout=5m`, and repair a failed rollout at once.